The go/no-go reference of the grant-rfp-writer skill, in Anthropic's Small Business plugin, tells bidders to weigh the cost to bid against a realistic probability of winning. It argues that small organizations lose more to over-bidding than to under-bidding. The reason it gives is opportunity cost: "every evening spent on a 5% chance is an evening not spent on a 40% one." The advice belongs to the reference's last check, fit and odds.